Restricted beta features, meaning those open only to selected organizations, require access for the specific organization that uses them. On Claude Models on Google Cloud (Anthropic managed), that is the new Anthropic organization created during setup for your Google Cloud project. It's separate from any Anthropic organization your company already has, and it needs its own access before it can use such a feature.